**The top of a Rust file that asks Claude for schema-constrained JSON**

Sending a plain JSON schema to the Claude API from Rust calls for a client, types for the request and its output format, a way to write JSON literals, and an asynchronous entry point that can pass errors up with `?`. The Claude Rust SDK provides the client as `anthropic::Client` and the request types in `anthropic::types::messages`, while `serde_json` provides `Value` and `json`. The entry point can be a `#[tokio::main]` function returning `anthropic::Result<()>`.

```rust
use anthropic::{Client, types::messages::{JsonOutputFormat, MessageCreateParams, MessageParam, Model, OutputConfig}};
use serde_json::{Value, json};

#[tokio::main]
async fn main() -> anthropic::Result<()> {
    let client = Client::from_env()?;
    // build and send the request
    Ok(())
}
```